**Q: My helper builds an `anthropic.MessageNewParams` and hands it to a different package that makes the call. A teammate says `option.WithJSONSet()` at the call site is the only way to add a body field the Anthropic Go SDK doesn't model. Is he right?**

He has one of two ways. `option.WithJSONSet()` is a request option, so it is supplied to the client or to the individual request. The Go SDK also lets you call `SetExtraFields` on the params struct itself, which adds an undocumented field to the JSON request body. In your layout, the helper can call `SetExtraFields` while it builds the params, and the calling package needs no extra option. Both approaches target the body. An undocumented parameter meant for the query string goes through `option.WithQuery()` instead.